**Q: I was given an id beginning with `wrkspc_` alongside my Anthropic key. Where does that go in Go code?**

That is the form of value carried by the `anthropic-workspace-id` header. The header is for an API key that is not scoped to one workspace. With the Claude API Go SDK, you set it on the client at construction time through `option.WithHeader`, passing the header name first and the id second:

```go
import (
    "github.com/anthropics/anthropic-sdk-go/v2"
    "github.com/anthropics/anthropic-sdk-go/v2/option"
)

client := anthropic.NewClient(option.WithHeader("anthropic-workspace-id", "wrkspc_..."))
```

Replace `wrkspc_...` with your full workspace id. With no key option supplied, the key itself still comes from the environment, for instance from `ANTHROPIC_API_KEY`.